The Code Review plugin from the Claude marketplace on claude.com does not review every pull request. It filters out those that don't need review and skips them automatically. Four kinds are skipped: closed pull requests, draft pull requests, automated pull requests, and pull requests that have already been reviewed. This filtering is part of the plugin's automated, multi-agent review of pull requests.